**Q: Does the claude-for-legal policy-starter skill have anything to draw on for Australia, Singapore or Canada?**

All three appear in the jurisdiction table that the skill, part of Anthropic's ai-governance-legal plugin, uses to choose model policies for a draft AI usage policy.

- **Australia:** the Law Council of Australia AI guidelines, OAIC AI guidance, state law society guidance and the Australian AI Ethics Framework.
- **Singapore:** the PDPC Model AI Governance Framework, MinLaw guidance and MAS AI fairness principles, the last of these for financial services.
- **Canada:** Law Society of Ontario/BC/Alberta AI guidance, OPC AI guidance and the TBS Directive on Automated Decision-Making.

The skill tells Claude to select among jurisdictions according to the `## Regulatory footprint` recorded in the team's practice profile, which is the plugin's configuration file.